**Give me a rule of thumb: when is it Inference hooks, and when is it the Compliance API? We're on Claude Enterprise.**

Ask when you need to act. If a request has to be stopped before the model sees it, use Inference hooks. They send each governed request (an inference request behind a user's conversation or session) to an AI security server that your organization or its vendor runs, and a `deny` verdict keeps the request from reaching Claude. If you want to review what has already occurred, use the Compliance API, which retrieves records for audit and export afterward. Inference hooks are limited to Claude Enterprise organizations. Claude Platform organizations with API access are out of scope, and the feature isn't offered on Amazon Bedrock or Google Cloud.